**Decision guide: what to do next, based on the Claude SMB Tour findings**

Anthropic's Claude SMB Tour ran hands-on workshops for small business owners, and Lina Ochman, Head of U.S. SMB, reported the lessons on September 10, 2026. She identified AI fluency, the ability to understand and use AI well, as a barrier to adoption. The situations below are matched to what she found.

**You use Claude chat daily and nothing else.** Many tour attendees were in this position and had never tried Claude Cowork, skills or connectors. Anthropic's recommended starting point is to install Claude for Small Business, a Cowork plugin that connects Claude to common small business tools, and ask Claude to "help me get onboarded onto the small business plug-in."

**You wonder whether your plan qualifies.** Claude for Small Business is available on any plan.

**Your written training keeps falling behind.** Some attendees said the same, telling Anthropic that features come out faster than they can follow and that team training is stale almost as soon as it is written. What worked on the tour, according to Ochman, was keyboard time with a helper nearby.

**Building agents feels intimidating.** Aim for a single workflow. Ochman reported that owners who built their first one felt empowered to continue and to deploy production agents, and that a few hours of guided practice was enough for most to go from chatbot use to multi-step tasks.

**You want an in-person workshop.** The article announced a second part of the tour for fall 2026, visiting all new cities and starting with Boston on September 16. Anthropic planned to use it to collect further feedback from small businesses and entrepreneurs to improve the product.